Provider Exchange is the Zoom Phone API tag that covers peering phone numbers. The path `/phone/peering/numbers` supports four methods: GET lists the numbers (`listPeeringPhoneNumbers`), POST adds them (`addPeeringPhoneNumbers`), PATCH updates them (`updatePeeringPhoneNumbers`) and DELETE removes them (`deletePeeringPhoneNumbers`). Carrier peering phone numbers are listed separately, with `GET /phone/carrier_peering/numbers` (`listCarrierPeeringPhoneNumbers`). The Zoom plugin's Phone reference in Anthropic's knowledge-work-plugins repository lists all five operations.